**Blocked and unanswered questions in Claude's multilingual benchmark**

Questions stopped by safety classifiers, along with questions that received no answer, do not count toward Anthropic's per-language results for Claude. For each individual score, such questions amount to 1.7 percent of the total at most. The models ran with adaptive thinking at the `max` effort level throughout. These conditions belong to Claude's scores on Global-MMLU, the benchmark that extends MMLU to 42 languages.